A retail group runs several workspaces inside one Slack Enterprise Grid. The online store's workspace is paired to one Claude organization and the wholesale workspace to another. Ingrid, an Owner of the online store's organization, tightened who may use Claude in Slack and is surprised that wholesale staff can still use it in their own workspace.

Claude Tag, the Claude app in Slack, doesn't apply one set of access settings across a whole Grid. Each workspace follows the access settings of the Claude organization it's paired to. Ingrid's change governs the workspace paired to her organization, and the wholesale workspace follows the other organization's settings.

To get the same limit there, an Owner of the wholesale organization opens **Claude's access > Channels > Slack**, goes to the **Advanced** tab, and turns on the restriction toggle under **Access**.